**Q: Our support bot should reference a complete help article, not one line pulled out of it. How do I get that from Claude's citations?**

Send each article as a custom content document, a document type in the Claude API citations feature where you define the chunks, and put the entire article body in a single text block. In Python, with `article_title` and `article_body` holding your article's strings:

```python
document = {
    "type": "document",
    "source": {"type": "content", "content": [{"type": "text", "text": article_body}]},
    "title": article_title,
    "citations": {"enabled": True},
}
```

With one block, the whole article is one citable chunk. The citation's `cited_text` field then holds the entire article rather than a sentence from it. The Claude Cookbook's citations notebook, which uses `claude-sonnet-5-5`, shows this with an order tracking article that is cited in full.